The /alts-brief skill in Anthropic's Claude for Financial Advisors plugin (GitHub repository anthropics/claude-for-financial-advisors) prepares a meeting-ready brief on a household's alternative investments, and it tells Claude to write that brief to a markdown file first. If the file Claude is about to write is already in the working folder, Claude must ask the advisor whether to replace it before writing and must never overwrite it without the advisor's say-so. The file carries client data, so it holds what the review needs and nothing more.